**Decision guide: should a QuickDesign job go to Kling 3 Pro?**

The QuickDesign skill, which accompanies the `@quickdesign/cli` tool for generating AI video from a terminal, treats Kling 3 Pro (`kling-3-pro`) as a budget alternative to Seedance 2.0 R2V (reference-to-video). These questions follow its guidance.

**Is it spoken-script UGC?** UGC means user-generated-content video. The skill says not to use Kling 3 Pro for spoken-script UGC, because Kling's text-to-speech is weaker than Seedance's native voice and `--reference-audio` continuity is missing. Talking-avatar work should always start at Seedance R2V.

**Does the job need voice continuity or faithful references to several products?** Kling 3 Pro is recommended where neither is required. It lacks a reference grammar, an audio-continuity primitive and native voice generation of Seedance quality.

**Is money tight, the animation simple and the voiceover absent?** This is a case for Kling 3 Pro, which the skill says is cheaper than Seedance 2.0 R2V at most durations.

**Is it non-UGC b-roll?** Supplementary footage such as a product rotation, an atmospheric loop or abstract motion also suits Kling 3 Pro.

**Did the user ask for Kling by name?** An explicit request is listed as a reason to use it.

**Would a smaller sibling do?** For loops where the quality bump of Kling 3 Pro isn't worth it, the skill points to `kling-3-standard`, which is cheaper and handles simpler animation. A separate model, `kling-o1-edit`, is an edit operation with a fixed cost of 64cr, and the skill regards it as niche.